**Decision guide: matching a task to the Design plugin for Claude**

The Design plugin in the Claude Marketplace names six areas of design work. To decide whether a task falls within its stated scope, compare the task with this list:

- A design needs review: critique.
- The work concerns the team's design system: design system management.
- An interface needs text: UX writing.
- A design must be checked for accessibility: accessibility audits.
- User research needs to become conclusions: research synthesis.
- A design is moving to developers: dev handoff.

Two of these areas center on language, and they are easy to tell apart by asking where the words come from and where they go.

**Choose UX writing when the words will appear in the product.** The plugin's listing illustrates this with "Write microcopy for our checkout flow error states". Microcopy means short interface text, and the prompt narrows the job to one place, the checkout flow, and one condition, its error states.

**Choose research synthesis when the material came from users.** Here the listing's example reads "Synthesize findings from our last 5 user interviews into actionable insights". The prompt identifies the input as the five most recent interviews and the output as insights that can be acted on.

The listing supplies example prompts for four of the six areas: critique, UX writing, accessibility audits and research synthesis. Design system management and dev handoff are named without an example prompt of their own.